**The error `ui.open: focus is true or left out` in a Claude Code mod**

This error is thrown when a Claude Code mod opens a pane and passes `false` for keyboard focus. An expression like `focus: items.length > 0` triggers it whenever the list is empty, because it evaluates to `false`. The fix is to build the options object without the field, then spread the field in when it's wanted. The true-or-omitted rule covers three fields of `$.ui.open`: `focus`, `closeOnEscape` and `holdToasts`.

```javascript
const pane = { id: 'hello-tabs', title: 'Hello tabs' }
// focus is present only when there is something in items
await $.ui.open(items.length > 0 ? { ...pane, focus: true } : pane)
```